An engineer running a language-tutoring chat app is planning a project to make it cheaper without hurting lesson quality. He has an eval that scores conversations, two Claude models under consideration, and a manager asking how many prompt rewrites to budget for.

For an eval-driven cost-reduction search on a Claude app, prompt rounds are capped at about 3-4 per model. A round means editing the prompt and measuring the new variant on the eval. The limit is counted per model, so he plans no more than three or four rounds for any model whose prompt he tunes.

The cap is a ceiling, and the work may end sooner. Wins come in rounds 1-2, which is why a long series pays poorly. Rounds also stop once two consecutive variants fail to beat the incumbent (the best configuration so far) beyond the eval's noise band, its range of chance variation.